Organizers using a conference-planning app can request a whole multi-day program booklet in one go. To make room for it, the developer raised the output limit a long way, and now some booklet requests die with no reply at all.

The likely cause is a connection that sits silent while the app waits for a single answer. Some networks might drop connections after a period of idleness, so the request can fail or time out before anything from Anthropic comes back.

With the Anthropic Python SDK, avoid pairing a large `max_tokens` value (the cap on output) with a non-streaming request. For longer-running work such as the booklet, consider the streaming Messages API. The SDK offers streaming by passing `stream=True` to `client.messages.create()`, or through a `with client.messages.stream(...) as stream` block.